Marisol runs IT for a regional logistics company that has just signed a Claude Enterprise contract. Her groups are created: dispatch, finance, warehouse systems and sales. She has spent an afternoon looking for a formula that says which team gets which Claude app.

There is no formula. The decision in front of her is surface access. A surface is a place where members use Claude, such as Claude chat, Claude Cowork, Claude Code or Claude for Microsoft 365. The decision has two parts: which surfaces each group gets, and when each one is phased in. It is a judgment call rather than a mechanical rule.

Marisol goes group by group and names the surfaces and the timing. She then applies her choices by switching each surface on organization-wide and granting it to the Custom roles attached to those groups. Members on built-in roles get every surface that is on.